Four Claude Code plugins share the marketplace repository that Dev looks after, and each moves at its own pace. His habit of tagging commits `v2.1.0` doesn't say which plugin the number belongs to, and he has been tracking that in a spreadsheet.

Claude Code's release tag format covers this case. Each release is tagged `<plugin-name>--v<version>`, for example:

```bash
git tag secrets-vault--v2.1.0
```

The `<version>` part has to match the `version` field in that commit's `plugin.json`, so this tag belongs on a commit where the manifest says `2.1.0`. When Dev tags by hand like this, he also keeps the marketplace entry's version in sync himself. Because the tag starts with the plugin's name, one marketplace repository can host several plugins with independent version histories, and version constraints from dependent plugins resolve against those tags.